Which screenshot size should an agent receive? An architecture firm's developer faces that question while automating repetitive edits in a drafting program. The workstations have very large monitors, and the prototype captures them at full size before passing the images to Claude Sonnet 5.

The agent relies on computer use, the capability for operating a computer, which Claude Sonnet 5 supports through the `computer_toolset_20260801` toolset and the `computer_20251124` tool version. Computer use on Claude Sonnet 5 works across a range of resolutions, with a ceiling of 2576px / 3.75MP, so captures from the big monitors should stay within that limit. The ceiling isn't necessarily the size to aim for. In Anthropic's internal computer use testing, images sent at 1080p provided a good balance between performance and cost. The developer can start at 1080p and then run the firm's own tests to find the ideal setting.